# What Import Does in Claude Desktop on 3P

Claude Desktop on third-party (3P) is Claude Desktop running in third-party mode, where an organization uses its own inference provider. People who move to this mode often have work elsewhere, and Import brings that work along. It copies claude.ai conversations and projects into the app, together with any tasks and Code sessions that an earlier install left on the same machine. All of it lands in the local session store, so a conversation begun on claude.ai can be continued against the organization's provider.

An import is a copy, taken once. It does not set up a live link to claude.ai. A chat started on claude.ai the day after an import stays absent from Claude Desktop until the user imports again.

The manual route is the **Import from Claude** wizard, which has three steps:

1. **Chats** handles the claude.ai export.
2. **Claude & Code** handles local sessions on this machine.
3. **Review** comes last.

Any step that isn't needed can be skipped. Someone with no claude.ai history, for instance, can move straight past **Chats**. A fourth step, **Duplicates**, is conditional: it shows up after the import, and only when an imported project has the same name as a project the user already has.

Separate from the wizard, Claude Desktop on 3P can automatically import sessions from an earlier third-party configuration on the same computer. Administrators control the wizard through the `claudeAiImport` managed configuration setting, but two of its keys have no bearing on the automatic path. Neither `enabled`, which turns the wizard on, nor `allowedOrganizationUuids`, which restricts the claude.ai organizations users may import from, affects automatic import.